**Duplicate hook handlers in Claude Code**

A hook handler (the command, endpoint, MCP tool, prompt or agent that a hook runs) executes once when the same definition appears in several settings files, for example in both `~/.claude/settings.json` and `.claude/settings.json`. Plugins and skills are the exception. A copy of that handler that comes from a plugin or a skill stays separate from the one in your settings.